A stdio MCP server may start in Claude Code without environment variables it expects. What it receives is Claude Code's own environment, with the variables that Claude Code strips from subprocesses removed, plus whatever its config entry sets. To supply a variable regardless of the launch environment or workspace trust, set it in the server's own entry in `.mcp.json`, under `env`.